**Q: So `/wasted-spend` in Windsor.ai for Social Ads can fix problems, but it waits for my go-ahead first. Correct?**

Correct. The `/wasted-spend` command in the Windsor.ai for Social Ads plugin for Claude finds ad spend that is not converting across all connected ad platforms, and it fixes that spend only after you approve. Windsor.ai's listing words it as "Find ad spend that is not converting across all connected ad platforms and fix it after you approve." This sets it apart from the plugin's `/optimization-review` command, which is read-only and never applies anything. With `/wasted-spend`, fixes can be applied, and your approval comes first.